After hours of tracing ancestors, a genealogy assistant's size check still reports a tiny conversation, so its summary step never fires. The Python code reads only `usage.input_tokens`, and the app uses prompt caching.

With prompt caching on the Claude API, `input_tokens` covers just the tokens after the last cache breakpoint. A sound trigger for on-demand compaction (the beta feature, header `compact-2026-09-04`, that summarizes a conversation when the application asks) adds the cached parts and the reply, which the next request also sends:

```python
usage = response.usage
next_request_tokens = (
    usage.input_tokens
    + usage.output_tokens
    + usage.cache_read_input_tokens
    + usage.cache_creation_input_tokens
)
```

Without caching, `input_tokens` plus `output_tokens` from the last response is the estimate. Another route is to send the same messages to the token counting endpoint. Either number is then compared with a chosen limit below the model's context window.